**The client tool loop: extract, run, reply**

The client tool loop is how an application answers a tool call from the Claude Messages API.

1. Extract: take `name`, `id` and `input` from the `tool_use` block in the response.
2. Run: execute the tool of that name in your own code base.
3. Reply: make a new request with two more entries in `messages`. First comes an `assistant` message holding the response's `content` exactly as received. After it comes a `user` message that has a `tool_result` for each `tool_use` block.